Naming the workspace on a single request is not enough when a Claude API key lacks a one-workspace scope. A Ruby job that sends several messages with such a key has to identify the workspace on all of them. In the Anthropic Ruby SDK that means repeating `workspace_id: "wrkspc_..."` in each `create`:

```ruby
["Solve: 27 * 453", "Solve: 12 * 9"].each do |question|
  client.messages.create(
    model: :"claude-opus-5-6",
    max_tokens: 16000,
    workspace_id: "wrkspc_...",
    messages: [{ role: "user", content: question }]
  )
end
```